Claude's crisis support banner, which offers resources such as crisis helplines or a safety plan tool, is optional. The person who sees it decides whether to use what it offers, and that decision has no consequences for their account. The resources exist to make help easier to reach for anyone who wants it. When the banner doesn't feel relevant to the situation, the person can simply dismiss it.